Raindrop, Sentry, and Splunk are partner platforms for Claude OpenTelemetry traces, and all three address agents. Raindrop offers agent monitoring and simulations. Sentry is for debugging broken code and misbehaving agents. Splunk is for observing, evaluating, and securing agents. The Claude API and the Anthropic SDK can send traces, the full records of requests, to any of them over the OpenTelemetry Protocol (OTLP).